Ingrid is an Owner of her company's Claude organization, and several engineers have asked her to let them check on desktop coding sessions from their phones. The feature they want is Claude Code's Remote Control, which currently tells them "Remote Control is disabled by your organization's policy". Ingrid opens the Claude Code admin settings at claude.ai/admin-settings/claude-code, expecting to switch it on, and finds a Zero Data Retention banner there.

The banner settles the question. When an Owner sees a Zero Data Retention banner in those admin settings, Remote Control isn't available for the organization, and an Owner can't turn it on. This differs from the ordinary Team and Enterprise case, where Remote Control is off by default until an Owner enables its toggle. Ingrid can tell her engineers that the feature is unavailable for their organization.